**`items.limits.source.organization`**

In the Anthropic Terraform provider, `items.limits.source.organization` is a read-only attribute of the `anthropic_workspace_rate_limits` data source and is always `organization`. It marks a limiter for which no workspace-level override is stored, so the organization's value applies to the workspace. In that case the limit's `value` equals its `org_limit`, the organization-level number for the same limiter type. Limits with this origin appear only when `include_inherited` is `true`, as in this configuration:

```hcl
data "anthropic_workspace_rate_limits" "inherited" {
  workspace_id      = var.workspace_id
  include_inherited = true
}
```